https://platform.claude.com/docs/en/about-claude/model-deprecations is the address of "Model deprecations", a Claude Platform page that answers two support questions for every Claude model. The first is whether the model is still supported, which its lifecycle status shows. The second is how long Anthropic commits to keeping it available, which its retirement commitment shows. Claude Sonnet 5 illustrates both values: its status is Active (legacy), and its retirement comes not sooner than June 30, 2027.